Seven tools make up the toolset of a Claude marketplace plugin for NodeZero penetration testing. Three have GraphQL in their names: `fetch_h3_graphql_docs`, `run_h3_graphql_query` and `run_h3_graphql_request`. Two refer to pentests: `get_pentest_details` and `setup_pentest_scope`. The remaining pair are `get_vulnerability_details` and `get_h3_terminology`. All seven are provided to Claude by the Horizon3 NodeZero plugin.